Whether a teacher's conversations are used to train Anthropic's models is settled by a default: for each verified educator account, training starts out switched off. Anthropic lists this among its measures for protecting student data, next to FERPA-aligned terms for educator accounts. The default applies in Claude for Teachers, Anthropic's free offering for K-12 educators in the US.